**Q: I'm fairly new to this. I'm writing the event listener classes for a Zoom Meeting SDK Custom UI app on Windows, and I'd like to know how much work they are. How many methods does each one make me implement?**

There are three listener interfaces, each with required virtual methods. According to the Windows Custom UI example in the partner-built Zoom plugin (anthropics/knowledge-work-plugins), `ICustomizedUIMgrEvent`, the listener for the Custom UI manager, has 3. `ICustomizedVideoContainerEvent`, the listener for the video container, has 6. `ICustomizedShareRenderEvent`, the listener for the screen-share render, has 3. The example registers each listener with `SetEvent` on the matching object and points to its Interface Methods Reference for the full list of methods.